The `/goal` evaluator in Claude Code is the model that checks, after a turn, whether the completion condition holds. It runs on whichever provider the session is configured for, so it uses the same provider as the rest of the session. Evaluation has its own cost: the tokens it consumes are billed in addition to what the main turns spend.